Once every 24 hours, an organization on Claude Platform on AWS can ask Anthropic support for higher rate limits or a higher usage tier through a form in the Claude Console. The reply goes to the contact email address entered in that form, after support has reviewed the request. Every field has to be filled before you click **Send request**. To open the form, a user signed in with the Admin role visits `platform.claude.com/spending/rate-limits` and clicks **Request higher limits**.